To get rid of stored secrets, a developer at a fishing-gear marketplace switched the product-description job from an API key to short-lived tokens. The job then moved to a new cluster, and its file uploads and batch submissions began failing. He had assumed that network restrictions only concerned keys.

The tokens come from Workload Identity Federation, and they get no exemption from a Claude Platform organization's IP allowlist (beta), the list of IP ranges from which covered requests are accepted. Requests made with an API key or with a Workload Identity Federation token are both checked on these Claude API endpoints: Messages, Message Batches, Token counting, Models, Files, and Skills.

His job uses Files and Message Batches, so the new cluster's public outbound address has to be on the list. An organization admin or owner adds it in settings, or the team changes the list through the Admin API.